**Importing a spreadsheet of supplier sites**

A procurement tool has a spreadsheet with 90 rows of supplier websites, some repeated, and its developer wants an agent to read only those. On Claude Managed Agents (beta header `managed-agents-2026-04-01`), the sites go in `allowed_domains` on the agent toolset's `web_fetch` entry, but the import needs cleanup first.

Any `allowed_domains` or `blocked_domains` list on `web_search` or `web_fetch` holds 1 to 64 domains, each 1 to 255 characters long. A domain may appear just once per list, and the API rejects requests that break these rules.

Start by removing repeated rows. `www.example.com` and `example.com` count as different domains, so listing both is permitted but uses two slots. Because a domain also covers its subdomains, keeping only `example.com` saves one. The final list must fit within 64.